**Q: I want only the agents created during a particular window. How do I filter `anthropic_beta_bedrock_agents` by date, and what happens to an agent created exactly on the boundary?**

Use the two optional string arguments `created_at_gte` and `created_at_lte`, which the Anthropic Terraform provider (public beta) offers on the `anthropic_beta_bedrock_agents` data source. `created_at_gte` returns agents created at or after the time you give, and `created_at_lte` returns agents created at or before it.

Both bounds are inclusive, so an agent created exactly at either time is returned. Set both for a window, or just one for an open-ended range:

```hcl
data "anthropic_beta_bedrock_agents" "window" {
  created_at_gte = var.window_start
  created_at_lte = var.window_end
}
```